# Questions and answers: spending less in Claude Code

**My tasks are simple. How do I cut their cost?**
Lower the effort level, which is the Claude Code signal for how many resources the model spends. Run the task type at the default first, then try one level lower. Keep descending a level at a time until you notice a change in quality.

**Claude overworks a small job. Should I change models?**
No. A model that knew enough but worked too hard has an effort problem, just like one that knew enough and tried too little. Changing the model is for cases where more effort did not fix things. If adjusting effort fails and a more capable model exists, that is a sign that your current model lacks the knowledge or capability for the task.

**I moved up a model after max effort failed. Do I keep max?**
Go back to the default, for example with:

```text
/effort auto
```

Every model uses the same level names, but a given level does not mean equal work on different models. The stronger model may finish the task with less effort.

**A newer version of my model came out. Does that change anything?**
It is a reason to revisit your regular tasks. If the more capable model gets the same results at a lower effort, those tasks might become cheaper.

**Is Ultracode one of the levels I step through?**
It is not. Ultracode is a separate Claude Code setting under which Claude, for substantive tasks, orchestrates dynamic workflows that fan work out to multiple agents. Whatever effort level the session uses, Ultracode works at that level.